**Design note: a resource panel for an MCP travel application**

*Scope.* This note covers how our AI application presents resources, the read-only data that Model Context Protocol (MCP) servers expose, under protocol version 2026-07-28.

*Freedom we have.* The protocol prescribes no UI pattern for resource discovery. Resources are application-driven, so retrieving, processing and presenting the context are our decisions.

*Patterns considered.*

| Pattern | Decision |
| - | - |
| Tree or list view for folder-like browsing | Adopt for travel documents |
| Search and filter interface | Adopt across servers |
| Manual or bulk selection of one or several resources | Adopt |
| Resource picker with preview | Adopt |
| Automatic inclusion or smart suggestions from heuristics or AI selection | Later release |
| Integration with existing file browsers and data explorers | Later release |

*Resource templates.* A template is a parameterized URI, so it needs input fields, and users should not have to know the exact format of each value. When a server declares the `completions` capability, the panel calls `completion/complete` as the user types. Entering "Par" for `city` in `weather://forecast/{city}/{date}` might offer "Paris" or "Park City", and "JF" for `origin` in `travel://flights/{origin}/{destination}` might offer "JFK".

*Rendering suggestions.* The result holds a `completion` object with `values`, `total` and `hasMore`. This excerpt is a travel server's answer for a destination field:

```json
{
  "resultType": "complete",
  "completion": {
    "values": ["BCN", "BGI"],
    "total": 2,
    "hasMore": false
  },
  "_meta": {
    "io.modelcontextprotocol/serverInfo": {
      "name": "travel-server",
      "version": "1.0.0"
    }
  }
}
```

The dropdown lists the entries of `values`, the array of suggested values, which here are `BCN` and `BGI`.